Elena's operations team manages all its work in ServiceNow, and three other departments read those records daily. Her engineers write plans with Claude Code, then paste the results into ServiceNow by hand days later, if they remember.

Claude Academy's AI-native SDLC playbook offers a configuration in which the legacy system is the truth. Jira, ServiceNow or the requirements tool holds the authoritative record, and the Markdown artifacts, such as `spec.md` and `plan.md`, are working copies. Claude reads the record at the start of the session. It then writes the outcome back through a Model Context Protocol (MCP) connector in the same session that produced the spec or the plan. For Elena's team, ServiceNow stays authoritative, and the write-back through the MCP connector replaces the delayed copy and paste.